**Q: Claude Desktop is showing me a key fingerprint for my SSH host. I always just accepted those. Isn't it a formality?**

It's a real check. A host key proves which machine you're connecting to. To verify a new one, compare the fingerprint shown by Claude Desktop or `ssh` with the machine's own fingerprint. The Desktop dialog or the `ssh` message names the machine in question, and it can be a jump host, so compare against the named machine.

When the fingerprints match, select **Trust and connect** or **Trust new key** in Claude Desktop, or answer `yes` in the terminal. When they differ, or you have no way to check them, don't connect, because something may be intercepting the connection.